An online furniture shop tags its product listings using a Go job that calls Claude Opus 5.6. The catalog has grown, and the owner has asked the developer to move the job to something cheaper. His first thought is to scroll through editor autocomplete and pick an older model from the SDK's constants.

The recommended route on the Claude API is a cheaper tier from the current generation. Those ids are `"claude-sonnet-5-6"` and `"claude-haiku-5-5"`. In the Anthropic Go SDK a model is passed as a plain string, so he swaps the value of `Model`:

```go
params := anthropic.MessageNewParams{
    Model:     "claude-haiku-5-5",
    MaxTokens: 16000,
    Messages: []anthropic.MessageParam{
        anthropic.NewUserMessage(anthropic.NewTextBlock("Suggest tags for an oak dining table.")),
    },
}
```

Autocomplete is a poor guide here, since the typed `anthropic.ModelClaude*` constants lag model launches and may cover only previous-generation models.